Long sessions in a circuit-design helper pile up schematics: a remote tool draws one, the engineer requests a change, the tool draws another. The developer wonders how to carry this history forward and whether old drawings cost anything against limits.

With the MCP connector's beta image support on the Messages API, schematics from the remote Model Context Protocol server sit inside `mcp_tool_result` blocks. A follow-up turn sends the assistant message back unchanged and keeps the `mcp-client-2026-11-21` header; any other `mcp-client` header makes a request with such an image return a 400 error. In Python:

```python
messages.append({"role": "assistant", "content": first.content})
messages.append({"role": "user", "content": "Add a fuse on the input."})

second = client.beta.messages.create(
    model="claude-opus-5-6",
    max_tokens=4096,
    betas=["mcp-client-2026-11-21"],
    mcp_servers=mcp_servers,
    tools=[{"type": "mcp_toolset", "mcp_server_name": "example-mcp"}],
    messages=messages,
)
```

Every image sent back counts toward that request's image limits.